**Clock drift and rejected federation tokens**

A JWT can have the right issuer, audience and subject and still be refused by Claude Platform's Workload Identity Federation because the workload host keeps the wrong time. Anthropic tolerates 30 seconds of skew when it validates the token's timestamps. During debugging, decode the JWT and confirm that its expiry is still ahead and its other two time values have passed: the claims are `exp` for the first, and `nbf` and `iat` for the rest.